**State words in the Claude for Manufacturing floor schematic**

State words are the text labels printed in every machine box of the floor schematic, the plant-floor SVG in Claude for Manufacturing artifacts. There are seven: `OK`, `WATCH`, `POOR`, `DOWN`, `NO DATA`, `OEE N/A` and `UNCONFIRMED`. The word sits beside the machine's name and figures, in `--font-mono`, at a size never below `--text-xs`. The plugin's style guide closes the rule with "Colour is never the only signal."